**What's `"type": "cloud"` doing in these Managed Agents config blocks, and what else can sit beside it?**

That key, placed inside an environment's `config`, selects a cloud sandbox for Claude Managed Agents (beta). An environment is the sandbox configuration that your sessions run in. Two fields let you customize the cloud variety: `packages` installs software before the agent uses the sandbox, and `networking` controls outbound network access. A Python example with both:

```python
environment = client.beta.environments.create(
    name="data-analysis",
    config={
        "type": "cloud",
        "packages": {"pip": ["pandas"]},
        "networking": {"type": "limited", "allow_package_managers": True},
    },
)
```

If you want the sandboxes running on your own infrastructure, a cloud environment is the wrong choice; use self-hosted sandboxes instead.